**Finding which Zoom APIs belong to which classic scope**

A developer building a Zoom integration with Claude may need to match a Zoom API to the classic OAuth scope, or permission name, that it is associated with. Zoom documents that mapping at https://developers.zoom.us/docs/integrations/oauth-scopes/, and a scope-by-scope list drawn from that page ships with the Zoom plugin, a partner-built Claude plugin in the anthropics/knowledge-work-plugins repository on GitHub. Inside the plugin, the list is the file `skills/oauth/references/classic-scopes.md`.